A worker that you start is one of the things that can run a sandbox in self-hosted Claude Managed Agents. With this setup, files move directly through the sandbox's working directory, the folder where the agent keeps its files. Put the input files there before you send the message. Afterward, read the agent's files from that same directory.